In the Claude Academy tutorial "Can you trust what AI tells you?", trust in AI is described with a single image: it is a dial you turn, not a switch you flip. A switch has only two positions, matching a simple "yes" or "no", while a dial can be set at many levels. The video uses this picture to present trust in an AI's answers as a matter of degree.